**The non-beta form of a per-turn reminder**

The text-block reminder is the fallback for Claude API integrations without beta `mid-conversation-system-clear-at-2026-08-21`. The reminder goes into the same user message as the tool output, as a `text` block following the `tool_result` blocks. Copies from earlier turns are left untouched. On models with preserved thinking, such as Claude Fable 5.2, the model acts on the newest copy, and the unchanged history keeps earlier thinking blocks valid. On Sonnet 5.5, this form too should not follow every tool result.